# Reference card: Access Transparency by platform

Access Transparency writes an `anthropic_access` event to your Compliance API Activity Feed when someone at Anthropic views covered data. This card applies with Enterprise Frontier Safeguards (EFS) or Enterprise Data Controls, which is in beta on Claude Platform.

## Actions that enable it for a workspace

| Platform | Any one of these actions |
| --- | --- |
| Claude Platform | Turn on EFS; attach a customer-managed key; turn off Anthropic Human Review |
| Claude Models on Google Cloud (Anthropic managed) | Turn on EFS; attach a customer-managed key; turn off Anthropic Human Review, which on this platform is possible only by using EFS |
| Claude Platform on AWS | Turn on EFS; attach a customer-managed key |

On all three platforms, activation is automatic, happens one workspace at a time, and can't be turned off.

## Exception for providers

If you offer EFS to your customers on any of the three platforms, different Access Transparency rules govern the organization that carries your customers' traffic, and no other organization.

## Request on Claude Platform on AWS

```http
GET https://aws-external-anthropic.{region}.api.aws/v1/compliance/activities?activity_types%5B%5D=anthropic_access
anthropic-version: 2023-06-01
```

- Sign the request with your AWS credentials.
- Set `{region}` to a region where one of your workspaces is located.
- Keep the optional `activity_types%5B%5D` filter when you want Access Transparency events only.
- Leave the brackets as `%5B%5D`, since unencoded brackets cause a signature mismatch.

## After reading

The feed delivers events. Verifying those events is an additional step, done with the transparency log.